A research assistant named Kwame works at a policy institute on a Claude Team plan. He wants Claude's research plugins for survey data, but nobody has set them up, and he doesn't know whom to email.

He can ask from inside the product. The plugins belong to Claude Science, which offers data analysis, literature search, and interactive viewers in a chat. If an organization hasn't set up Claude Science and allows requests for it, a member selects **Request access** at claude.ai/science, which asks an Owner. On a Team plan, Claude may also offer **Request access** in a chat on his computer.

The institute's Owner finds Kwame's request in **Organization settings**, on the **Requests** tab under **Notifications** or **Home**. The direct address is claude.ai/admin-settings/notifications?tab=requests.